**We connect MCP servers. How much of that setup lands in a customer's Transcript?**

Running on Claude Platform, and the customer owns the Enterprise Frontier Safeguards (EFS) bucket.

Definitions are left out, while activity is shown. On Claude Platform, Transcripts (the readable copies of prompts and responses, delivered only for requests that lead to a Safety Case) omit your MCP server definitions and tool definitions. Tool calls and their results are included, so the customer's team can read what was called and what came back.

Don't treat the omitted tool definitions as private, either. A customer who holds the bucket and sends requests might infer your tool definitions even with no Safety Case, so they shouldn't contain secrets.